Credential isolation in Claude Tag controls which Slack channels can use a credential, but it doesn't isolate what Claude knows. Workspace notes that Claude saves from a public channel are read by sessions in every channel of the workspace. Claude can also search public channels by keyword without being added to them, the same way any member of the workspace can.